PermissionRequest hooks in Claude Code automatically approve or deny tool permission requests with custom logic; they were first added in version 2.0.45 (November 18, 2025). Claude Code 2.0.54, released November 26, 2025, extended them so that they could process "always allow" suggestions and apply permission updates.